**A TypeScript cache probe for the Claude API, line by line**

A cache probe is a short scratch script that tests whether prompt caching (reuse of an unchanged request prefix at the cache-read rate) is working on the Claude API. It is written for the project's own stack, so a TypeScript service gets a TypeScript probe. In the sketch below, `buildRepresentativeRequest` and `sendAndGetUsage` are placeholders for the project's own code: the first assembles a typical request, and the second sends a serialized body and returns the usage figures from the response.

```typescript
import { buildRepresentativeRequest, sendAndGetUsage } from "./project";

const meters = [
  "input_tokens",
  "cache_creation_input_tokens",
  "cache_read_input_tokens",
  "output_tokens",
];

const body = JSON.stringify(buildRepresentativeRequest());
const first = await sendAndGetUsage(body);
const second = await sendAndGetUsage(body);

for (const m of meters) {
  console.log(`${m}: first=${first[m]} second=${second[m]}`);
}

process.exit(second["cache_read_input_tokens"] === 0 ? 1 : 0);
```

The body is serialized once and reused, which guarantees that both calls carry the same bytes. The loop prints all four usage meters side by side for the two responses: `input_tokens`, `cache_creation_input_tokens`, `cache_read_input_tokens` and `output_tokens`. The last line holds the verdict. Only one number decides it, the second response's `cache_read_input_tokens`, and a zero there ends the script with a non-zero status.

Two warnings apply to every run. Both requests consume real tokens, so the probe is run only with approval for that spend. It may also execute the project's tools; if those tools change state, the script is aimed at a scratch environment.